**If I run Replay Theater next to another Claude Code mod that draws above the prompt, they compete for the same space, don't they?**

Yes. The band above the prompt in Claude Code is shared, and when another mod draws there as well as Replay Theater, only one of them shows. Replay Theater uses that band for the hint it displays after a turn with file edits:

```text
▶ Replay: 5 edits (press r)  [ Replay ]
```

One mod in the same claude-code-playground repository that also uses this area is `token-weather`, which draws a live forecast of the context window above the prompt. The hint's button isn't the only way into a replay: typing `/replay` and pressing Enter opens it too.